**Q: How do I make the 1M-context version of a model the one preselected in the picker? Claude Desktop, 3P.**

Use `prefer1m` together with `supports1m`. Claude Desktop v1.21459.0 (2026-07-14) added `prefer1m` as a subfield of `inferenceModels` for third-party (3P) deployments. It makes a model's 1M-context variant the default selection in the model picker when it is paired with `supports1m`. That pairing is the condition under which the behavior was described, so check that the model's `inferenceModels` entry has both subfields if the 1M-context variant isn't showing up as the default choice.